The enterprise-search plugin's `search-strategy` skill, in the GitHub repository anthropics/knowledge-work-plugins, defines four fallback cases for searches across connected sources such as chat, email and wikis. They are numbered in this order: a source is unavailable, a source returns no results, all sources return nothing, and a source is rate limited. For each case the skill gives Claude a specific response to follow.